**Where to look first when a tunneled tool call fails**

Your MCP server is the last thing to examine after a tool call through a Claude Enterprise MCP tunnel goes wrong. Begin by confirming that the tunnel client has a connection to Anthropic. Next, see whether Anthropic and the proxy completed their TLS handshake; a failure there shows up in the proxy log as `tls handshake failed` or `refused inner TLS handshake`. Only then check how the proxy routed the request to your server. Those three points of failure are checked in that sequence. For a research preview tunnel, the sequence applies from release 3.0.0 onward.